Claude's cloud browser, a browser that runs on Anthropic's servers, is in beta. Three plans are part of its rollout: Pro, Max, and Ultra. The rollout is gradual and covers web, desktop, and mobile. The cloud browser isn't available on the Free, Team, or Enterprise plans.